An editor at a regional newspaper asks for two lists: staff with no ceiling on Claude spending, and staff who may not go past what their plan includes. The Spend Limits API for Claude Enterprise separates these cases in the `amount` field of each member's effective row, the row showing the limit that actually applies. There, `null` means unlimited, while `"0"` means the member cannot use Claude beyond their plan's included usage. This Python SDK loop makes both visible:

```python
client = anthropic.Anthropic()

effective_limits = client.beta.organization.spend_limits.effective.list(limit=20)

for effective_limit in effective_limits:
    scope = effective_limit.scope
    if scope.type == "user":
        amount = effective_limit.amount or "unlimited"
        print(f"{scope.user_id}: {amount}")
```

A null amount prints as `unlimited`. The string `"0"` is non-empty, so it prints unchanged, provided it has not been converted to a number first. The Enterprise Admin API key needs the `read:spend_limits` scope.